# Four misconceptions about async tools in the Claude Messages API

Two terms recur below. A running result is a `tool_result` block that sets `status: "running"`. A late result is a `tool_result` that arrives after an earlier result of the same call.

**"Any tool can report that it's still running."** Only a custom tool that the request defines may have a running or late result. For other tools, the API rejects the request with a message that includes ``a `tool_result` can set `status: "running"`, or follow an earlier result of the same call, only when the call's tool is a custom tool that the request defines.``

**"A tool that I name `wait` satisfies the wait tool requirement."** A custom tool with that name doesn't count. When `messages` contain a running or late result and the custom tool is the only `wait` in `tools`, the error reads `a request with a running or late result needs an entry for the wait tool`. The custom tool and its earlier calls in `messages` need a new name before the real wait tool is declared.

**"Long-running tools are a natural fit for batches."** Batch processing doesn't support async tools. A batched request that has the wait tool, or a `status` field on a `tool_result` block, produces no 400 error and instead finishes with an `errored` result. Such requests belong outside a batch.

**"Cleaning up old async results is free."** Rewriting async calls as ordinary calls, each with one final result, edits past messages. The prompt cache is invalidated from the first edited message onward, or from the start if the wait tool is also removed. Where responses include thinking blocks, the same edits can fail the prefix check.